No Claude Managed Agents session can start from nothing, because each one must point at the ID of an existing agent. A developer who has only a prompt, a model choice and a list of tools has to turn them into an agent before anything runs. Those settings travel as top-level fields named `model`, `system` and `tools`, alongside `mcp_servers` and `skills`, in the request that opens every integration: `POST /v1/agents`.